An IT technician at a school is building a small dashboard for the front-office mailbox. He wants one panel showing what has happened in the mailbox and another describing the mailbox itself.

Two single-operation tags in the Zoom Mail API match those panels. The partner-built Zoom plugin for Claude lists them in `references/mail.md`, part of its `rest-api` skill in the `anthropics/knowledge-work-plugins` repository:

```
GET /emails/mailboxes/{email}/history   list_mailbox_history
GET /emails/mailboxes/{email}/profile   get_mailbox_profile
```

The History tag holds `list_mailbox_history`, summarized as "List history of events for mailbox." The Mailbox tag holds `get_mailbox_profile`, summarized as "Get the mailbox profile." Both use GET against the base URL `https://api.zoom.us/v2`. The reference advises checking each operation's exact scopes on its Zoom API Hub page before implementation.